**File review: the day-planner skill for Claude**

The file under review is `day-planner/SKILL.md`, a made-up teaching example from Claude Academy. A skill is a named folder of written instructions that Claude opens when a job calls for it.

```markdown
---
name: day-planner
description: Use this when I ask you to plan my day.
---

# Day planner

## Steps

- Check my email for anything I need to do.
- Check my calendar for anything I need to do.
- Make one plan for the day, with a time for each thing.

## Keep in mind

- Put anything due today first.
- Say where each thing came from: email or calendar.
- Keep noon to 1:00 free for lunch.
- Don't reply to any email or change my calendar. Only make the plan.
```

**Location and format.** The instructions are in a plain text file named SKILL.md inside the folder `day-planner`. The format is Markdown, so `#` introduces headings, `-` introduces list items, and the rest is plain English.

**Top lines.** Two `---` lines enclose `name`, which gives what the skill is called, and `description`, which says when to use it. The message "Plan my day." is such an occasion, and the AI responds by opening this file and following it.

**Steps.** Three items cover the job: two places to check and one plan to produce.

**Rules.** The last item under "Keep in mind" sets a boundary, since it limits the AI to planning and forbids replies and calendar changes.

**Length.** A colleague asked to plan the day could work from these lines, which is the standard for what a skill should keep. Nothing here is beyond what the user could have typed, so the user can read, question and trim any line.